**Q: Endpoint for seeing an agent's versions in Managed Agents on Amazon Bedrock?**

Call List Agent Versions, which is a `GET` request on the agent's `versions` path:

```
GET /anthropic/v1/agents/{agent_id}/versions
```

Replace `{agent_id}` with the ID of the agent whose versions you want. The path extends the Get Agent endpoint of the Managed Agents API on Amazon Bedrock, `GET /anthropic/v1/agents/{agent_id}`, and it differs from List Agents, `GET /anthropic/v1/agents`, which lists agents. To read fields such as `system`, `tools` and `metadata` for a version that is not the current one, retrieve the agent by its `id` with `version`.